`allowedMcpServers`, the Claude Code allowlist for MCP servers, is an array of objects, and each object has exactly one key. `serverName` takes a string limited to letters, numbers, hyphens and underscores. `serverCommand` takes an array of the command and its arguments, matched exactly. `serverUrl` takes a URL pattern with `*` wildcards. Two valid entries look like this:

```json
{ "serverName": "github" }
```

```json
{ "serverCommand": ["npx", "-y", "@modelcontextprotocol/server-filesystem"] }
```